`addEventListener` is the way to attach handlers in an MCP app widget, according to the `build-mcp-app` skill in Anthropic's `mcp-server-dev` plugin. Inline event handlers such as `onclick="..."` in HTML are blocked in the widget's iframe, which leaves a widget that renders but whose JS doesn't run. A separate script-src restriction makes `eval` and `new Function` raise errors, so they should not be used, and data should be read with `JSON.parse`.

```js
card.querySelector("a").addEventListener("click", (e) => {
  e.preventDefault();
  app.openLink({ url: e.currentTarget.href });
});
```